Code review on a pet-insurance claims helper turns up a retry module that treats every streamed reply from Claude as one long string, collected by a hand-built buffer. Ever since the helper gained tools and thinking, a saved "partial reply" sometimes holds half a tool call.

Two best practices cover error recovery for Claude Messages API streams. The first is to rely on the SDK's built-in message accumulation and error handling. In the Python SDK, for example, `stream.get_final_message()` on a `client.messages.stream(...)` stream returns the complete `Message`.

The second is to handle content types. One message can contain several content blocks: `text`, `tool_use` and `thinking`. Tool use and thinking blocks can't be partially recovered, so the module should resume from the most recent text block.

Streams with structured outputs or strict tools are an exception. After an interruption, their partial output is discarded and the request is sent again.